**No permission on a custom tool call means no restriction, right? I was going to treat `None` as go-ahead in my Rust Managed Agents client.**

Treat it as the opposite. With Claude Managed Agents (beta), an `AgentCustomToolUse` call whose `evaluated_permission` is `None`, or anything other than `Allow`, `Ask` or `Deny`, should not be executed. Give the match a final arm that refuses and stops your loop with an error. Returning `anthropic::Error::other(problem)` ends your function only, and the session itself stays open.

```rust
use anthropic::types::beta::sessions::events::BetaManagedAgentsAgentEvaluatedPermission as Permission;

match &call.evaluated_permission {
    Some(Permission::Allow) => { /* run the tool, send its result */ }
    Some(Permission::Ask) => { /* confirm, run after the echo */ }
    Some(Permission::Deny) => {} // the server answers it
    other => {
        let problem = format!("Refusing {}: permission {other:?}", call.id);
        return Err(anthropic::Error::other(problem));
    }
}
```